Disappointing eval results on Claude Opus 5.6 raise two questions before a model change. Was the effort parameter, which balances intelligence against speed and cost, set to `xhigh` or `max`? Is the shortfall in demanding reasoning or long-horizon agentic work? When both answers are yes, the next step on Claude Platform is to switch to Claude Fable 5.2 (`claude-fable-5-2`), a model built for those two kinds of work.